A product manager named Bea installed several integrations on claude.ai months ago and has lost track of them. While working with Claude Code in a cloud session, she asks, "Which of my integrations are installed?" A colleague trying the same question in his local terminal finds Claude has no tool for it.

The difference comes from the `ListConnectors` tool. It lists installed claude.ai connectors, and it is available in cloud sessions only. Bea's cloud session has the tool, so Claude can report her installed connectors. Her colleague's local session does not. To get the list through Claude Code, he needs to work in a cloud session. A related tool, `SearchMcpRegistry`, searches for claude.ai connectors by keyword and is likewise limited to cloud sessions.